**Steering the reply by starting it yourself**

An extraction tool for an older Claude model might force a format by ending its request with an assistant turn that already holds the first characters of the answer. Moving this tool to a Claude 4.6 model, a later model, or Claude Mythos Preview means redesigning that step, because support for it ended starting with Claude 4.6 models and Claude Mythos Preview. The pattern is known as a prefilled response on the last assistant turn, and a migration plan should include replacing it with another technique.